Combining a handful of library photos into a single album sheet takes a selection of at least 2 and at most 14 photos with one plugin in the Claude plugin marketplace. The sheet can be arranged as a grid or as a strip, and once exported it is kept in the user's MegaScenes account. The plugin that helps choose the photos and produces this sheet is Photo Album Builder, made by MegaScenes.